# Logging standard: what to record when a Compliance API file request fails

A 404 from a file endpoint of Anthropic's Compliance API is hard to investigate if only the response body was saved. Record these fields.

**The ID you sent.** For a `claude_file_...` ID, the body names the underlying UUID instead, as in `File not found: 0d3b8f72-6c1e-4a59-b2de-7f4c9a1e5b60`. This body comes from the file endpoints and the generated-file endpoints alike, for a deleted file or one absent from every organization the key can read.

**Where the ID came from.** An ID taken from a message's `generated_files` array is resolved by looking up the originating chat. Any other `claude_file_...` ID is reconciled against recent `claude_file_uploaded` or `claude_file_deleted` activities. Deletion removes the content, while the activity records stay in the Activity Feed for the 6-year retention window.

**The chat ID, for generated files.** The wording of the failure varies with the endpoint, the ID's form and what is missing:

| Endpoint | Possible messages |
| --- | --- |
| Generated-file metadata | `Generated file not found` |
| Generated-file content | `Generated file content not found`, `File content not found` |
| Either | `File not found`, `Chat conversation not found` |

All of them lead to the same chat lookup, so group them under one log category.

**The project ID, for `claude_proj_file_...` IDs.** `No file is found with the provided id.` may only mean that the ID predates the last save, since each save issues a new one. Finding the current ID needs the project:

```text
GET /v1/compliance/apps/projects/{project_id}/attachments
```

**The `request-id` response header,** which support asks for on escalation.